**Questions and answers: which Code with Claude session deals with how much Claude reasons?**

*A developer wants Anthropic's talk on choosing the amount of reasoning for a task. Which one is it?*
That is "The Thinking Lever," a San Francisco session of Anthropic's Code with Claude event.

*What question does the session start from?*
It starts from a question that Anthropic words this way: "how much should Claude reason for a given task?" Anthropic presents this as a new decision for developers.

*Why do developers now face that decision?*
According to Anthropic's summary of "The Thinking Lever," the choice comes from two things, adaptive thinking and effort controls.

*Which subjects does the session take up?*
Thinking budgets are one subject and effort levels are another. Alongside those two, the session covers the tradeoffs that come with the decision.

*What are those tradeoffs?*
Anthropic lists three: cost, latency and quality. Latency means the delay before a response arrives, while cost and quality refer to the expense of the work and the standard of the result.

*Does the session's question concern one setting for all work?*
The question is asked about "a given task," so the unit of the decision in Anthropic's framing is the individual task.

*Is there a way to view the session?*
The page for "The Thinking Lever" on claude.com includes a link labeled "Watch recording."